**Reference: Voice Mode Settings in the Claude Apps**

Voice mode, in which you speak to Claude and Claude speaks back, has four settings of its own.

**Listening mode**
- *Hands-free:* Claude listens throughout, and you speak whenever a thought arrives.
- *Push-to-talk:* Claude hears you only while you hold the button, and letting go sends what you said. This option is in the iOS and Android apps.

Separately from this setting, the mic can be muted during a voice conversation whenever you do not want Claude listening.

**Language**

Voice conversations work in many languages other than English, with those languages in beta. Claude will not work out which language you speak automatically, so make the choice before starting. Prompting Claude to make the switch is the alternative to picking the language in settings.

**Voice**

Several voices are offered for Claude's spoken replies. Choose the one you like.

**Model (paid plans only)**

Subscribers on paid plans can choose which model runs the conversation. The more capable Opus and Sonnet models are available alongside Haiku, the quicker model. Whatever model you normally use for text chat becomes the default in voice mode. The choice is not fixed for the session: when the discussion grows more complex, the model picker lets you switch in the middle of the conversation.

| Setting | Condition |
|---|---|
| Hands-free or push-to-talk | Push-to-talk is in the iOS and Android apps |
| Language | Beta beyond English; no automatic detection |
| Voice | Several options |
| Model | Paid plans |